Every worker at a film post-production studio pauses whenever any one of them receives a 429 from Anthropic's Compliance API. The developer assumed that this status always means the studio has spent its allowance, yet one huge editing session keeps freezing the whole fleet.

The pause rule is too broad. One 429, known as "server busy reading large transcripts", comes from no request budget. It shares status 429 and the `rate_limit_error` type with real rate limits, but it carries `transcript_read_server_busy` in `error.details.error_code`. It doesn't mean that the studio exceeded the shared limit of 600 requests per minute per parent organization, or any other budget.

The worker should read that code first. When it matches, that worker waits the seconds in `retry-after` and resends the same request. Only the messages endpoint for local sessions, which run on users' machines, returns this error.